**Writing a design doc for a Claude Fable 5.1 agent. Which method of shortening context should it name as the default, and what stays under the thinking check afterwards?**

Name server-side compaction or context editing; these are the preferred methods on models with preserved thinking, including Claude Fable 5.1. Preserved thinking is the Claude API check that matches each replayed `thinking` block to the `system` prompt, `tools` and messages that preceded it. It compares the conversation as you sent it, so the API's own threshold compaction and context editing don't count as edits.

For the second part, note an asymmetry. After a threshold compaction block, the check on `messages` restarts from that block. `system` and `tools` remain checked, so the doc should require both to stay unchanged across a compaction.